**Encouraged, ask-first and off-limits: section two of a nonprofit's Claude policy**

The second section of a nonprofit's AI use policy for Claude (Team or Enterprise) divides uses into three groups: what is encouraged, what needs a conversation first, and what is off-limits. Its content draws on the answers from the anonymous staff check-in run before drafting. Encouraged uses should come first, and the not-permitted list should stay short. A long list of limits reads as a warning, and staff then stop using the ask-first route.